Employment law is not the same in every jurisdiction, and neither are compensation ranges, equity terms or at-will provisions. For that reason, a business owner drafting an offer with Anthropic's Small Business plugin is told to have qualified legal counsel look at the template first. The closing warning reads, "This template requires legal review before use in any employment context." It appears in `offer-letter-template.md`, the offer letter template of the plugin's job-post-builder skill.